Spans from several different chats in Claude for Excel, PowerPoint, Word, or Outlook can share one session identifier in an organization's OpenTelemetry collector. This happens because reopening an older chat from the history list leaves the identifier unchanged. A fresh random value is created only when the task pane loads or the chat is cleared, as when a user begins a new chat, deletes all chats, or signs out. The attribute is `session.id`, found on the per-turn root span `agent.query` among others, and it should not be read as a one-to-one chat ID.